**I've run plenty of assistants against large production repos and watched them struggle. Why would Windsurf's Cascade do better, if it's just a good model underneath?**

Windsurf's position is that the model alone isn't enough. Drawing on its background in ML (machine learning) infrastructure and years of work with large enterprises, Windsurf built systems for parsing and understanding complex codebases. Anthropic's case study says these systems complement Claude's strengths and that Cascade, Windsurf's AI coding agent, can understand and work with production code. Anshul Ramachandran of Windsurf said: "Success with AI in production environments starts with understanding complex codebases. Without that foundation, even the best AI models will fall short."